# Troubleshooting: an MCP extension behaves differently across peers

These entries apply the rules of SEP-3392 (Extension Lifecycle, created 2026-09-25) for Model Context Protocol (MCP) extensions. R means the released core protocol revision in which a promoted extension's feature became core, for example `2027-01-01`.

**Symptom: the server no longer advertises an extension, yet the feature works.**
Look at the revision that the request declares. At R or later the feature is core behavior, and it applies with or without the extension identifier. A server responding under R or later has no need to advertise the extension or to respond with it, so nothing is broken.

**Symptom: after the client stopped advertising the identifier, older servers lost the feature.**
The advertisement was removed too early. A request that declares a revision before R is governed by the extension's final revision. While a client supports such revisions, it SHOULD continue to advertise the identifier so that a server lacking R can fall back to the extension behavior.

**Symptom: the team cannot find the sunset date for the advertisement.**
There is none. A peer stops advertising when it has dropped support for all revisions earlier than R.

**Symptom: a Stable extension that was never promoted acts one way with server A and another way with server B.**
Compare the negotiated protocol revisions. A Stable extension introduces breaking changes only in a new revision keyed to a core protocol revision, and each peer pair follows the definition for the revision it negotiated. The identifier can be the same in both cases, since a new one is used only when both behaviors must coexist under one protocol revision. A revision that changes behavior already defined for an earlier protocol revision violates a MUST NOT.